A veterinary scheduling product runs on the Claude API for some customers and on Microsoft Foundry for others. While wiring in a remote appointments server, the developer finds three similar-looking beta names and wonders whether they stack like add-ons.

They are alternatives. The MCP connector, which lets the Messages API call remote Model Context Protocol (MCP) servers, is in beta on both platforms. Its beta headers all begin with `mcp-client`, and each turns on a different version of the connector. `mcp-client-2026-11-21`, `mcp-client-2026-09-15` and `mcp-client-2025-11-20` are three such versions.

For each deployment, choose exactly one MCP beta header and confirm that the platform accepts it. Send it in the `anthropic-beta` HTTP header. Beta names for other features go in the same header, separated by commas, so the limit of one applies only to the `mcp-client` family.